The Claude for Foundation Models Swift package (beta, requiring the OS 27 betas) manages the full token lifecycle for App Attest on iOS and macOS. On first use of Claude on a device, it requests a challenge from Anthropic, attests the device with Apple's `DCAppAttestService`, and exchanges the verified attestation for a Claude API access token. That token expires after 1 hour, and the package requests new tokens as they expire. The app itself contains no attestation code.